**Where does a sample order id like `A-1001` go?**

The schema of a `lookup_order` tool states that `order_id` is a required string. To also hand Claude a concrete value, a Go developer writes a complete sample input as a map, with `"order_id"` as key and `"A-1001"` as value, and wraps it in a slice. The Anthropic Go SDK accepts that slice in the `InputExamples` field of the tool's `anthropic.ToolParam`, outside any beta namespace.

```go
InputExamples: []map[string]any{{"order_id": "A-1001"}},
```